A developer at a consulting firm launches his Zoom tracking server halfway through a client call. The call finishes, but no report appears. His code follows the meeting-events webhook example in the partner-built Zoom plugin (anthropics/knowledge-work-plugins), where the ended, joined and left handlers act only if state for that meeting already exists. That state is created on `meeting.started`, which his server missed. When state does exist, the `meeting.ended` handler sets the status to `ended`, stores `end_time` and `duration` (in minutes) from `payload.object`, and triggers post-meeting processing through `processMeetingRecords`. The `meetingState` variable is a `Map` keyed by meeting ID.

```javascript
const { object } = payload;
const state = meetingState.get(meetingId);

if (state) {
  state.status = 'ended';
  state.end_time = object.end_time;
  state.duration = object.duration;
  await processMeetingRecords(meetingId, state);
}
```